Two assistants at a museum share one S3 bucket. The audio-guide writer has been sending data there for a while, and a second workspace for gift-shop questions has just been pointed at it. The developer sends a few test prompts, sees fresh files and assumes the new workspace is ready.

That conclusion is unsafe. With Enterprise Frontier Safeguards (EFS, in beta) on Claude Platform on AWS, the usual signal is new objects under `slab/` or `safeguards-data/slab/` in the bucket chosen under **Sealed Safety Data storage**, which receives prompts, responses and model reasoning encrypted in Anthropic's format. When another workspace already sends data to that bucket, new objects don't show that the second workspace's bucket selection took effect.

The museum's developer should ask the Anthropic account team before sending real traffic to the gift-shop workspace, and until then send only test requests with no sensitive data.